# Worked example: from a weekly news skill to an agent

A computational biologist following the Claude Academy course AI Fluency for Scientists (beta) has a skill, saved from an earlier chat with Claude, that produces a report on her field when she says "give me my weekly news report." She wants an agent instead: an AI that pursues a goal on its own by taking a step, checking what came back, choosing what to do next, and repeating until the job is finished.

She begins in the same chat by asking how the two differ:

> I want to turn this skill into an agent. First I want to understand the difference. Make me a visualization that compares the anatomy of this skill with the anatomy of an agent that has the same objective, so I can see what additional pieces would turn this into an agent.

Her task at this point is to notice which pieces the agent has that her skill lacks.

Next she sets the schedule and raises the question of delivery:

> I want this to run every Monday at 9 a.m. We will need to figure out the best way for me to receive these news briefings. Give me your top three recommendations and what, if true, would make each recommendation the best one. Then go ahead and build the agent.

She keeps talking it through with Claude until everything is set up. Had her plan been unable to schedule work, she would have triggered the skill herself every Monday.

Finally, she asks Claude to diagram the workflow that the agent will follow, split into granular steps, each showing an input and an output.